A courier company's support bot answers "where is my parcel?" by scanning Claude's reply for phrases like "look up order" and then calling the tracking service. The phrase matching breaks whenever the wording changes.

Tool use is the Claude Platform feature meant for this. It lets a developer give Claude tools to call external services and APIs from within the Messages API. The tracking service is exactly such an external API, so the developer offers it to Claude as a tool in place of the phrase scanner.

The bot stays on the Messages API, which provides direct model prompting and is best for custom agent loops and fine-grained control. That suits a team that wants to keep its own conversation loop. Claude Managed Agents is Anthropic's other way to build: a pre-built, configurable agent harness running in managed infrastructure, best for long-running tasks and asynchronous work.